**Q: Our developers are resourceful. If I block their mods through managed settings, can't one of them just flip the option back in a project settings file or start Claude Code with `--settings`?**

They can't. The options in question, `allowManagedModsOnly` and `allowModsToOverrideDenyRules`, belong to the built-in guard, the policy mod that Claude Code loads ahead of the mods users install. Mods are plugins that run code inside Claude Code. Claude Code ignores these options in user, project and local settings files, and in a file passed with `--settings`. An entry in one of those places neither sets an option nor loosens one, so your managed value still applies.

This works in both directions: putting `allowManagedModsOnly` in a project settings file doesn't turn it on either. It has to be in managed settings.